**Q: So Prosper Global already has Claude running live on community feedback, hooked into Zendesk?**

Not at the time of the Claude for Nonprofits case study. Nayid Orozco, Prosper Global's AI Solutions and Delivery Manager, said of CARM, its Community Accountability Reporting Mechanism: "We are still in a testing phase here, not a fully integrated production system." Results were being checked case by case before any live use. The team was working toward a shared Claude Project holding the CARM grading guidance and standard prompts. With it, a "focal point," meaning the staff member who handles feedback in a given country, could get consistent translation, theme tagging, and a suggested grade without building the setup. The connection to Zendesk, CARM's feedback management system, was a plan for the following months.